# How to approve a tool call in an unattended `claude -p` run

A non-interactive Claude Code run needs something to answer permission prompts. That role belongs to a permission host, meaning a `--permission-prompt-tool` or the Agent SDK's `canUseTool` callback. With no host, and outside `dontAsk` mode, a call that would prompt is denied unless something approves it. A `PermissionRequest` hook can supply that approval.

1. **Register a command hook on `PermissionRequest`.** The event fires as Claude Code is about to ask for permission to use a tool. Its matcher takes tool names with the same values as `PreToolUse`, such as `Bash`.

2. **Read the request from stdin.** The JSON includes `session_id`, `transcript_path`, `cwd`, `permission_mode`, `hook_event_name` set to `"PermissionRequest"`, `tool_name` and `tool_input`. MCP tools add an `mcp_server` object. There is no `tool_use_id`, unlike in `PreToolUse` input.

3. **Return a `decision` object.** This Python hook allows one command and denies the rest:

```python
import json, sys

event = json.load(sys.stdin)
if event["tool_input"].get("command") == "npm run lint":
    decision = {"behavior": "allow"}
else:
    decision = {"behavior": "deny", "message": "Only npm run lint is approved."}

print(json.dumps({"hookSpecificOutput": {
    "hookEventName": "PermissionRequest",
    "decision": decision,
}}))
```

Exit code 2 isn't read as a decision on this event, so the `decision` object is required to allow or deny on the user's behalf.

4. **Plan for adding a host later.** When a call reaches a `--permission-prompt-tool` or a `canUseTool` callback, the hook and the host run side by side. The first to decide wins, so neither is guaranteed the final word.